**Exporting every session from a shell script, no SDK. What's the request sequence?**

Follow the cursor. Most Claude Managed Agents (beta) list endpoints return a `next_page` value, an opaque cursor for the following page. Start without `page`, using `limit` to cap the items per page:

```http
GET /v1/sessions?limit=20
x-api-key: <key>
anthropic-version: 2026-10-21
anthropic-beta: managed-agents-2026-04-01
```

Copy `next_page` from the response into the `page` query parameter of the next request, with the same headers:

```http
GET /v1/sessions?limit=20&page=<next_page value>
```

Repeat until a response carries `next_page: null`, which means there are no more results. Before reusing this loop elsewhere, check the endpoint's reference page: Message Batches, Models and several Admin API endpoints paginate with `after_id`/`before_id` instead.